**Interview questions on the Claude advisor tool, with model answers**

**1. Explain the advisor tool in two sentences.**
It is a beta feature (header `advisor-tool-2026-03-01`) in which a faster, cheaper executor model performs a task and consults a higher-intelligence advisor model mid-generation for a plan or a course correction. It suits long-horizon agents, such as coding agents, computer use and multistep research pipelines, where most turns are mechanical but an excellent plan is crucial.

**2. When would you argue against adding it?**
A strong candidate names three weaker fits. Single-turn Q&A leaves nothing to plan. A pure pass-through model picker already lets its users choose their own tradeoff between cost and quality. And some workloads genuinely need the advisor model's full capability on every turn.

**3. How many HTTP round trips does a consultation add in the Messages API?**
Normally none. The advisor is consulted within the same `/v1/messages` request that your application sent. Listen for the exception: when a turn pauses mid-call, the application resumes it with a follow-up request.

**4. A colleague copies a tool of type `advisor_20260301` from a Messages API request and asks how it maps to Claude Managed Agents. What do you say?**
The two products are configured differently. The Messages API takes that tool in the request's `tools`. Managed Agents takes `advisor` in the agent's `multiagent` block, and it has no `max_uses` or `max_tokens` options, so those two settings cannot be carried over.